**A conversation about scripting team changes in Claude Enterprise**

Priya needed to move twelve people between teams in her company's Claude Enterprise (claude.ai) organization, and she asked Tomás whether it could be automated.

*Tomás:* The Admin API added user management on July 14, 2026, in beta for all Claude Enterprise organizations. It covered listing members, looking them up by email address, changing a member's role, removing members, sending and withdrawing invites, and managing groups and their membership.

*Priya:* We have custom roles. Can the script create new ones?

*Tomás:* That release offered reading custom roles, so plan on fetching them only.

*Priya:* My member lookup worked without any special header. Will the group step work the same way?

*Tomás:* No. Member and invite requests took no beta header, but group and custom-role requests required this one:

```
anthropic-beta: ce-user-management-2026-07-13
```

*Priya:* I'd like a dry run that prints current membership first.

*Tomás:* An Admin API key with the `read:org_audit` scope could call every user-management `GET` endpoint, which suits a report that only reads.

*Priya:* The project lasts three days. I don't want the key lying around afterward.

*Tomás:* Set an expiration when you create it on the Admin keys page of the Claude Console. That option arrived July 8, 2026, for both API keys and Admin API keys, as a preset, a custom duration or **Never**. The advance email to the creator is for keys with a lifetime of at least 7 days, so don't count on one for a three-day key. The Admin API reports each key's expiration in the `expires_at` field of List API Keys. Keys made before the feature existed were left as they were.